**Q: What value am I waiting for on a new EFS user profile, `eligible` or something else?**

You're waiting for `active`. The status `eligible` belongs to your own application to become a platform. For an end customer's user profile in Enterprise Frontier Safeguards (EFS) on Amazon Bedrock, retrieve the profile and read its programs. In the Anthropic Python SDK:

```python
client = anthropic.Anthropic()

profile = client.user_profiles.retrieve(profile_id)

print(profile.programs)
```

Check `programs.efs.status`. Once it reads `active`, Anthropic has approved the profile and onboarding can continue with the customer's Bedrock project. The C# and Go SDKs write the same field as `Programs.Efs.Status`.